**Q: I take it `build-mcp-server` is purely a router and hands every project off to another skill?**

Only half of the time, by count of paths. The `build-mcp-server` skill in Anthropic's `mcp-server-dev` plugin recommends one of four paths for an MCP server, and it scaffolds two of them itself:

- A remote streamable-HTTP server is scaffolded inline.
- An MCP app is handed off to `build-mcp-app`, the skill for in-chat UI widgets.
- An MCPB, meaning a local stdio server packaged with its runtime, is handed off to `build-mcpb`.
- A local stdio prototype is scaffolded inline, with a note about upgrading to MCPB.

So the handoffs happen for the MCP app and MCPB paths, while remote streamable-HTTP and the local stdio prototype stay with the entry skill.